Two conditions block a custom Agent Skill from use in claude.ai or Claude Cowork: its automated security scan failed, or that scan has not finished yet. A pass with a warning is different, since members can still use the Skill and see a caution notice in front of it. After a failure, an organization owner or a member with a custom role able to manage **Libraries** can allow the Skill in some cases, though not all. These rules take effect in Claude Enterprise organizations that have enabled the **Plugin security scanning** setting.